**Fixing a run link after moving workspaces**

Testers of a board-game rules assistant attach a link to each bug report so engineers can inspect the run. The team has since moved its API key into a separate workspace, and the link template still carries the old value.

A Claude Managed Agents session has a trace at an address built from the workspace and the session ID. For a key in the Default workspace, Python code prints it this way:

```python
print(f"Trace: https://platform.claude.com/workspaces/default/agents/sessions/{session.id}")
```

`session` is the object returned by `client.beta.sessions.create`. The `default` segment is correct only for the Default workspace. When the API key belongs to any other workspace, that segment must be replaced with the workspace ID:

```python
print(f"Trace: https://platform.claude.com/workspaces/{workspace_id}/agents/sessions/{session.id}")
```

The team sets `workspace_id` in its own configuration to the ID of the workspace that now holds the key.